**Shape of an `npm` plugin entry in Claude Code's `marketplace.json`**

An `npm` plugin source sits inside a plugin entry as an object under the entry's `source` key, and the object's own `source` field is `"npm"`. In the entry below, Claude Code fetches the `formatter` plugin from the package `@<SCOPE>/<NAME>`, within the semver range `^2.0.0`, from a registry other than the default one.

```json
{
  "name": "formatter",
  "source": {
    "source": "npm",
    "package": "@<SCOPE>/<NAME>",
    "version": "^2.0.0",
    "registry": "https://npm.example.com"
  }
}
```